**The Quality Register and the root-cause-capa skill**

Claude for Manufacturing, a plugin in Anthropic's claude-plugins-official repository, keeps a page titled "<Site>: Quality Register" that lists open corrective actions. Two skills share each row. The `ncr-writeup` skill creates the row when it writes a nonconformance record (NCR), and `root-cause-capa` adds what only an investigation can know.

Rows are keyed `<site>_<ncr_ref>`. To the row, `root-cause-capa` contributes the step reached in the 8D corrective action report, the leading cause marked as a candidate, the supplier-caused flag, and the effectiveness-check date once one has been committed. The escape clock, containment and recurrence fields belong to `ncr-writeup`, so the skill instructs Claude to read the existing row and carry them forward; blanking them on a rewrite would lose the register's key deadline. Where the NCR was written elsewhere and no row exists, Claude builds one from the NCR it was handed.

A row holds references rather than content. The NCR and the 8D show up as identifiers plus a one-line summary. Cost data from the internal 8D stays out, as does anything from the redacted customer pack. The supplier signal lives on the Supply Chain page, and the register shows only the flag.

Reporting follows a strict condition. Claude may describe the register as updated only when the publish call returned a URL during that run. Otherwise the page is offered in the conversation with the line "The Quality Register was not updated: [reason]." The register closes the plugin's Chain 2. It is also one of two pages that Chain 5 produces from a single run; the other, Supply Chain, comes from `supplier-quote-request`.